Verifying that a webhook delivery from Claude Managed Agents (beta) is authentic takes the endpoint's signing secret. Creating an endpoint generates that 32-byte value, which begins with `whsec_`, and you get only one chance to see it, so save it somewhere secure at that moment. To hand it to the Python SDK, put it in the environment before constructing `anthropic.Anthropic()`, which reads it from the variable named `ANTHROPIC_WEBHOOK_SIGNING_KEY`.